**Which List Models request fits your platform?**

Claude models can be listed through three endpoints. Each URL ends in `/v1/models` and each example request sends `anthropic-version: 2026-10-21`. The host, the credentials and the place of the workspace ID differ.

*You call the Claude API directly with an API key.* Use `api.anthropic.com` and send the key as a bearer token:

```bash
curl https://api.anthropic.com/v1/models \
    -H 'anthropic-version: 2026-10-21' \
    -H "Authorization: Bearer $ANTHROPIC_API_KEY"
```

*You use Claude Platform on AWS.* The host includes the AWS region, and the request is signed with AWS Signature Version 4 (SigV4) under the service name `aws-external-anthropic`. The workspace ID goes in a header:

```bash
curl https://aws-external-anthropic.$AWS_REGION.api.aws/v1/models \
    -H 'anthropic-version: 2026-10-21' \
    --aws-sigv4 "aws:amz:$AWS_REGION:aws-external-anthropic" \
    --user "$AWS_ACCESS_KEY_ID:$AWS_SECRET_ACCESS_KEY" \
    -H "x-amz-security-token: $AWS_SESSION_TOKEN" \
    -H "anthropic-workspace-id: $ANTHROPIC_AWS_WORKSPACE_ID"
```

*You use Google Cloud, Anthropic managed.* The host is `claude.googleapis.com`, and both the project ID and the workspace ID are segments of the URL path. The bearer token is an access token printed by gcloud:

```bash
curl https://claude.googleapis.com/v1/projects/$ANTHROPIC_GOOGLE_CLOUD_PROJECT/locations/global/workspaces/$ANTHROPIC_GOOGLE_CLOUD_WORKSPACE_ID/invoke/v1/models \
    -H 'anthropic-version: 2026-10-21' \
    -H "Authorization: Bearer $(gcloud auth application-default print-access-token)"
```

When a script moves from one platform to another, three things need review. The credential changes between an Anthropic API key, an AWS key pair with a session token, and a gcloud access token. The workspace ID is absent from the direct request, travels in the `anthropic-workspace-id` header on AWS, and sits in the path on Google Cloud. The location is a region variable in the AWS host name and the literal `global` in the Google Cloud path.